A data analyst at a research lab saved a list of file IDs from earlier Claude API runs in which the code execution tool generated output. Much later she runs a script to collect those outputs, and one request comes back with HTTP status 404 although she copied the ID correctly.

The response body explains it: `error.details.error_code` is `file_expired`. The Claude API's Download File endpoint, `GET /v1/files/{file_id}/content`, returns status 404 with this code once the file's `expires_at` has passed. From that point the content is no longer available.

She changes her script in two ways. It now fetches each tool-generated file before its `expires_at` and stores a local copy, and it treats `file_expired` as its own case, reporting the file as expired and not as a mistyped ID.